**Checking the work queue without waiting**

To check a self-hosted environment's work queue in Claude Managed Agents (beta) without holding the poll open for new work, give the SDK work poller a null wait time. Zero is not the way to do it, since a numeric wait has to fall between 1 and 999 milliseconds. In Python, set `block_ms` to `None` on `work.poller()`. TypeScript code sets `blockMs` to `null` on `new WorkPoller()`, and Go code sets `BlockMs` to `param.Null[int64]()` on `environments.NewWorkPoller()`.